**Q: Can BrightHire in Claude pull scorecards from our ATS? I heard Greenhouse is mentioned.**

Yes, you heard correctly. BrightHire's listing in the Claude marketplace says that it can retrieve and analyze "interviewer scorecards and candidate assessments from your ATS (e.g., Greenhouse)." ATS refers to the applicant tracking system that holds your candidate records. Greenhouse appears there as an example of such a system, and it is the one ATS that the listing names. Among the tools on the BrightHire listing are `get_scorecards` and `get_candidate_summary`.